Wen, a brand strategist, has collected taglines from four accounting-software vendors. Each is phrased so differently that she can't see who is chasing which customer.

The competitive-brief skill in Anthropic's product-management plugin extracts a positioning statement for each competitor, using one template:

```
For [target customer] who [need/problem], [Product] is a [category] that [key benefit]. Unlike [competitor/alternative], [Product] [key differentiator].
```

The first sentence captures whom the product serves, the need those people have, the category the product belongs to and its main benefit. The second names the competitor or alternative it sets itself against and the differentiator that separates it. Wen fills in the brackets once per vendor, drawing on material such as homepage headlines and review-site descriptions, and ends up with four statements of the same shape that can be read side by side.